`organization_requires_own_api_key` is an error code that the Claude Compliance API returns in `error.details.error_code` on a 403 `permission_error`, when deleting a project in the new projects experience or one of its files. It means the project's organization has compliance settings under which only an API key created in that organization can delete this kind of project. Resend the request with a Compliance Access Key that covers only the project's organization.